**Worked example: a bulk archive handler**

Suppose a user of the email-agent demo, from Anthropic's claude-agent-sdk-demos repository, wants a chat button that archives newsletters. The demo's action-creator skill has Claude write an action template, whose `handler` function runs when the button is clicked. This request fits the skill's bulk email operation pattern: search emails, filter, apply an operation to each one, and return a count.

Wrapped in error handling, the core of the handler looks like this, where `query` holds a Gmail search string:

```typescript
try {
  const emails = await context.emailAPI.searchWithGmailQuery(query);
  for (const email of emails) {
    await context.archiveEmail(email.messageId);
  }
  return { success: true, message: `Archived ${emails.length} emails` };
} catch (error: any) {
  context.log(`Action failed: ${error}`, "error");
  return { success: false, message: `Failed: ${error.message}` };
}
```

Both branches return an `ActionResult`, the object that the skill says a handler must always return. Each includes the two required fields, the boolean `success` and the human-readable string `message`. Three optional fields are left out here: `data` for structured data, `suggestedActions` for follow-up actions, and `refreshInbox`, which refreshes the inbox. Adding `refreshInbox: true` to the success branch would refresh the inbox after the archiving.

The try-catch block follows the skill's instruction to always wrap operations this way and return meaningful errors. The `context.log()` call serves debugging and the audit trail. For work that needs intelligent processing, the skill points to `context.callAgent()`, which this simple archive does not call.

One more best practice applies before the handler is finished: idempotency. The skill asks that handlers be designed to be safely re-runnable when possible.